At a landscaping company, the office manager keeps a text file of house rules for writing quotes and copies it into Claude each morning. The company's one programmer has a bigger wish: he wants Claude to run his pricing code as part of the same job.

Custom skills in Claude cover both needs. A custom skill gives Claude specialized knowledge and workflows that are specific to an organization or to one person's work style. The size is flexible. The manager's rules can become a skill of just a few lines of instructions, while the programmer can build a multi-file package with executable code. Skills are available on the Free, Pro, Max, Ultra, Team, and Enterprise plans, and they require code execution to be enabled.